After a reorganization, Samuel wants to relabel one of the identity providers that his media company trusts in its Anthropic organization. His first attempt, with the label `github-actions`, comes back with HTTP 409.

The 409 means the name is taken. In the Claude API's beta Update Federation Issuer endpoint, the `name` body parameter replaces the slug identifier of a federation issuer, a registered external OIDC provider. A name uses lowercase letters, digits and hyphens, runs from 1 to 255 characters, and must be unique within the organization. A duplicate returns 409. Samuel picks an unused slug:

```bash
curl https://api.anthropic.com/v1/organizations/federation_issuers/$FEDERATION_ISSUER_ID \
    -H 'Content-Type: application/json' \
    -H 'anthropic-version: 2026-10-21' \
    -H "Authorization: Bearer $ACCESS_TOKEN" \
    -d '{"name": "video-team-ci-2"}'
```

`$ACCESS_TOKEN` stands for an OAuth access token with the `org:admin` scope, because Admin API keys are not accepted. A label such as "Video Team CI" would break the slug format with its capitals and spaces.